Path B in the claude-for-manufacturing geometry estimate means a drawing plus a different prior part whose model on file is named as the starting point. The prior model is opened, the drawing's changes are applied, and the result is saved as a new document, so the prior model is never overwritten. The `origin` is `adapted_from_prior`. A new revision of the same part does not qualify and is C2. Where the prior model is unavailable, the line falls back to C2 and the estimate says so.